Suppose Claude Code's sandboxed commands should reach GitHub on any port, all of npm's subdomains, and a single API host restricted to port 443, without the sandbox prompting for them. Three entries cover it: a portless domain, a leading-wildcard pattern, and a host with a `:443` suffix. They are placed in the `allowedDomains` array under `sandbox.network` in `settings.json`:

```json
{"sandbox": {"network": {"allowedDomains": ["github.com", "*.npmjs.org", "api.example.com:443"]}}}
```